Everything at a farm equipment dealer runs on Google Cloud, and its developer is designing a troubleshooting assistant for mechanics. He wants declined answers to be detected cleanly, and he is weighing the Messages API against Managed Agents.

The mechanism is a streaming refusal, in which a safety classifier ends a response for a possible policy violation. On Claude Models on Google Cloud, both Anthropic managed and Google managed, the Messages API is the only API listed with streaming refusal support. The same holds for Amazon Bedrock, Amazon Bedrock (bedrock-runtime) and Microsoft Foundry. On all five, the status is Available for all models. Managed Agents support, which is in beta, is listed only for the Claude API and Claude Platform on AWS.

Staying on Google Cloud, he builds on the Messages API, checks for `stop_reason` `"refusal"` when each stream ends and discards the partial text if he finds it.